`auto` is the Claude Managed Agents permission policy that hands each tool call to the server for evaluation. The server considers the tool, the call's input and the session content so far, and then runs the call, denies it, or pauses for your approval. It is recommended for the agent toolset. Since `auto` is the default for neither the agent toolset nor MCP toolsets, it has to be set explicitly:

```json
{
  "type": "agent_toolset_20260401",
  "default_config": { "enabled": true, "permission_policy": { "type": "auto" } }
}
```